Telling Claude Tag something in Slack saves it to channel memory, the facts Claude keeps as it works in that channel. Some guidance should rank above those saved facts, such as a lasting convention for how the team wants work done. For that, open the channel's Configure page on claude.ai and write the standing guidance in the field named **Channel instructions**, which takes priority over memory.